**Claude Tag API access requirements at a glance**

The Claude Tag API exposes how Claude is configured in Slack channels and workspaces. For an audit of those settings, these conditions apply:

- Status: beta, with the beta header `experimental-claude-tag-2026-10-21`
- Eligibility: Claude Enterprise organizations only
- Credential: an Enterprise Admin API key, which the SDK samples expect in `ANTHROPIC_API_KEY`
- Scope: `read:claude_tag`, with no other scope required